Counting tool calls from the session-level stream alone will undercount them in a Claude Managed Agents (beta) session where a coordinator delegates to subagents. That stream is the primary thread: it shows what the coordinator does, plus a condensed view of subagents made of thread status transitions and cross-thread messages, not every subagent tool call. For the detail, list each subagent thread's own events with `GET /v1/sessions/{sid}/threads/{tid}/events`, where `{tid}` is the thread's ID. In the Python SDK the equivalent is `client.beta.sessions.threads.events.list(thread_id, session_id=...)`.